Working from one's own PowerPoint template is possible when building decks in Claude. A user can upload a custom template along with design references, draw on example slides, and have changes to a presentation applied with that template. These capabilities come from Plus AI MCP, a plugin on the Claude marketplace that connects Claude to Plus AI.